**When to load which reference while building an MCP server**

Different references belong to different stages of building a Model Context Protocol (MCP) server. Creating evaluations, in Phase 4, calls for the Evaluation Guide. Implementation, in Phase 2, calls for the Python or TypeScript implementation guide. The SDK documentation is read across Phase 1 (research and planning) and Phase 2. Ahead of all these come the core documents, namely the protocol's sitemap and a best practices guide. This staged, as-needed loading is how Anthropic's mcp-builder skill, in anthropics/skills on GitHub, organizes its reference files.